**Getting rid of the Claude project that is currently open**

Someone already viewing a Claude project doesn't have to return to the Projects page to remove it. Beside the star icon sits a three-dot "..." button, and its menu holds the needed command. A confirmation pop-up follows, answered with "Yes, delete." If the open project happens to be archived, it needs unarchiving first, or the command won't be shown. The command is labeled "Delete."